Diligence is the closing half of the Delegation-Diligence loop, the outer loop around each AI interaction in Claude Academy's AI Fluency for Small Businesses course. It asks, "Did AI get this right, and am I owning the result?" Practicing Diligence involves three actions: verifying the output against what you know, being transparent about the role AI played (including with customers), and standing behind the output.